# Code review: a breaking change to a Beta MCP extension

This review covers a pull request against an illustrative Beta extension of the Model Context Protocol (MCP), checked against SEP-3392 (Extension Lifecycle, created 2026-09-25). The author's description reads:

```
- Rename a required field in the settings object (breaking).
- Publish under a new extension identifier because of the break.
- Peers enable the extension whatever settings arrive.
```

**Line 1.** Can this be additive? Experimental and Beta extensions SHOULD prefer a new optional field or a capability flag in the settings object over a break. Please consider that first.

**Line 2.** This follows the SEP-2133 rule that every breaking change MUST use a new identifier, and SEP-3392 replaced that rule. The identifier is fixed at creation and survives stage changes. At Experimental and Beta, a breaking change keeps it, which means the identifier promises no compatibility from one revision to the next.

If the break stays, the extension SHOULD signal it by adding or incrementing a `revision` string in its settings object. The value below is only an example:

```json
{ "revision": "2" }
```

**Line 3.** With that field, peers can detect a mismatch. A missing `revision` stands for the initial revision, and a peer that sees a `revision` it does not recognize SHOULD NOT enable the extension. Accepting whatever arrives is also a problem for a second reason: at every stage, implementers SHOULD handle extension data from a peer as untrusted, which SEP-2133 requires.

**Missing item.** The specification MUST state which protocol revisions each of its revisions applies to. Add that statement for the new revision.